Running the same custom Agent Skill on claude.ai, in Claude Code, and through the API means managing separate uploads, and nothing aligns them automatically. Keeping them consistent is the organization's job, done through a synchronization process that it builds itself. That process needs one authoritative copy of the Skill's files to work from. The recommended home for that copy is Git, treated as the single source of truth.